An expense-reporting tool reads photographed receipts. Its backend reaches Claude through Amazon Bedrock (bedrock-runtime), and the developer is writing a validation step so that uploads are prepared correctly before each call. He needs the exact rules for pictures on that platform.

On Amazon Bedrock (bedrock-runtime), vision, meaning image input, is offered through the Messages API for all Claude models. Three conditions apply. Images must be base64 sources, embedded in the request body. A single image can be at most 5 MB, counted base64-encoded. The total request size is also lower.

His validation step should encode each receipt, compare the encoded size with 5 MB, and put the data in an `image` content block. If a receipt needs shrinking, he should confirm that the printed text is still legible, since heavy JPEG compression can make text difficult to read.